"Confirm Cleanup + Upgrade Posture" is step 5 of the Meeting SDK Web runbook in the Zoom plugin for Claude. On the cleanup side, it says to leave the meeting and release SDK resources cleanly, and to remove listeners and subscriptions during component or app teardown. On the upgrade side, it says to re-check quarterly version enforcement windows before release updates of a Zoom Meeting SDK Web app.